The think-first instruction for Claude Sonnet 5.5 is one sentence, appended as the final line of the system prompt on requests that use adaptive thinking:

```text
Think the problem through before you answer.
```

It makes the model think before answering more often on tasks that need a few steps of working out and a JSON reply. The instruction has a limit: when a request includes no tools and sends `thinking: {"type": "between_tools"}`, the setting without up-front thinking, the line has no effect.